**How do I get my task going again after a subagent dies with an API error in Claude Code?**

Start with the text after the colon, because that part names the real problem:

```text
Agent terminated early due to an API error: <error detail>
```

A subagent is a helper agent that Claude hands part of the work to, and this message (Claude Code v2.1.199 or later) tells you its API request failed for good. Work out which underlying error the detail describes, such as a usage limit or a server error, and follow the recovery steps for that error. Once the underlying error has cleared, you have two ways to continue: ask Claude to retry the task, or resume the subagent that stopped.